# Decision guide: model and effort level in Claude Code

Two settings shape how much thinking Claude Code puts into a task: the model and the effort level.

**Model.** The Claude Code team at Anthropic recommends Opus with thinking for everything. Opus is bigger and slower than Sonnet, but in the team's experience it has to be steered less and handles tools better, so the job almost always finishes sooner than it would on a smaller model.

**Effort level.** Run `/effort` in a session and pick one of six levels:

| Level | What it gives |
| --- | --- |
| low | Fewer tokens, faster |
| medium | The step between low and high |
| high | More tokens, more intelligence |
| xhigh | Deeper reasoning than high, without the full token cost of max |
| max | Claude reasons for as long as it needs |
| auto | Claude chooses per request |

**Which level for which job?**

- Complex coding or agentic work, such as a multi-file feature: switch to xhigh.
- A hard debugging problem or an architecture decision: switch to max. It consumes usage limits faster, so turn it on per session.
- Speed and a small token bill matter most: choose low.
- You would rather not decide each time: choose auto.

**Before you hand off the task.** The team also advises writing a detailed spec first. A spec removes ambiguity, and the more specific your instructions are, the better the output. "Fix the login flow" leaves Claude guessing, while a spec that names the failing case, the expected behavior and the files in scope gives it a clear target.